**Auto-completion and go to definition when editing the Ruby SDK**

For auto-completion while working on the Anthropic SDK for Ruby, the contributing guide of anthropics/anthropic-sdk-ruby rates Solargraph's support as quite good, though not its go to definition. For jumping to a definition, the same guide rates Ruby LSP's support as quite good, though not its auto-completion. Neither tool excludes the other: Solargraph can be installed alongside Ruby LSP.